An AI agent that has to send mail through Resend may need to attach a file, copy extra recipients or schedule delivery. Three attachment sources are supported (local file, URL or base64), along with CC/BCC, reply-to, scheduling, tags, topic-based sending, and both HTML and plain text content. Emails can be sent singly or in batches, and they can also be listed, retrieved, updated or cancelled. These abilities belong to the Resend connector listed in the Claude marketplace.